**Headers of List Federation Issuers**

List Federation Issuers (`GET /v1/organizations/federation_issuers`), in the Claude API's beta organization endpoints, accepts two optional headers. `anthropic-version` is a string, and `anthropic-beta` is an array of AnthropicBeta values. A version header can be sent in curl like this:

```bash
-H 'anthropic-version: 2026-10-21'
```

Separately from these two, the request must be authenticated with an OAuth access token that has the `org:admin` scope. Admin API keys are not accepted.